**Q: Claude just made our charts from the program spreadsheet and they look good. Is there anything I should check before I call them done?**

Yes. Decide who the primary audience is, then check that the charts emphasize the metrics that audience cares about. Stakeholders look for different stories in the same data. Board members want financial health and risk indicators, while major donors seek impact narratives and return on investment. Grant officers need evaluation data and sustainability metrics, and staff and volunteers respond to program performance and participant feedback.

If the visualizations lead with the wrong story, tell Claude who will see them and ask for a targeted revision, for example: "Grant officers are the primary audience, so emphasize our evaluation data."